# Decision Guide: What to Clean Up After an Okta Email Mismatch in Claude

Correcting the Okta attribute mapping and completing a full sync does not remove accounts created while SCIM provisioning and single sign-on (SSO) were sending different emails. These questions apply to Claude Enterprise plans and Console organizations that use SCIM.

**Was organization creation restricted during the mismatch?**
If it was, people whose SSO login matched no provisioned account were stopped with "Account creation is blocked". If it was not, they bypassed your organization, and some may have created free personal Claude accounts. Contact Claude Support to have these rogue free accounts removed. Then enable "Restrict organization creation" in your organization's Identity and access settings, so that unprovisioned people get a clear error instead of a personal account.

**Do accounts with the incorrect email still exist?**
These are ghost accounts: the originally provisioned seats, which can never be used. Support handles their deprovisioning. Once they are gone, people with the corrected email may need to be re-invited or re-provisioned.

**Are new logins failing with an out-of-seats error?**
Ghost accounts can occupy every contracted seat, and in that case logins fail even though the mapping is now correct. If the error appears while contracted seats are available, that is also a case for Support.

**Do the SCIM and SSO attributes look identical, yet people still can't reach their seats?**
Escalate to Support. The team is also the contact when you need confirmation of the email Claude recorded for specific people during SCIM provisioning.

**What to send**
Include your organization's domain, the affected person's email, and screenshots of your attribute mappings.